Your marketplace hosts a Claude Code plugin that needs a dependency from `your-shared-marketplace`, and by default Claude Code won't install across marketplaces. The permission comes from your side, because the marketplace hosting the plugin being installed is the root marketplace. Open its `.claude-plugin/marketplace.json` and add the other marketplace's name to the `allowCrossMarketplaceDependenciesOn` array:

```json
"allowCrossMarketplaceDependenciesOn": ["your-shared-marketplace"]
```